A company's jurisdictional footprint, its escalation table, any recorded house classification policy and any noted classification history or prior settlements all bear on how a proposed worker should be classified. In Anthropic's employment-legal plugin (claude-for-legal repository), these details are read from one config file, `~/.claude/plugins/config/claude-for-legal/employment-legal/CLAUDE.md`. Under its `## Outputs` heading, the file also supplies a work-product header that varies with the user's role. Loading that context and placing the header at the top of the output are instructions that the worker-classification skill gives Claude.